Dele, a new intern at a hosting company, has been handed a long string of letters and digits and told to make a disk check raise an alarm. He is unsure where the string goes and how to say whether he is opening an alarm or closing one.

Two fields in the body of a PagerDuty Events API v2 `/v2/enqueue` request settle both questions. The pagerduty-api skill in the claude-tag-plugins repository documents `routing_key` as the integration key, 32 hexadecimal characters long, and `event_action` as one of three values:

```
"routing_key": "<32-hex-char integration key>",
"event_action": "trigger" | "acknowledge" | "resolve",
```

Dele's string belongs in `routing_key`, which also authenticates the request, since this API takes no `Authorization` header. To raise the alert he sends `trigger`. He sends `acknowledge` to acknowledge it and `resolve` to resolve it.